**I assumed Claude only had standard pricing, so our charity pays what any company pays. Am I wrong?**

You are: Claude has nonprofit pricing. The place to learn how to access it is a guide on Claude Academy called "Getting started with Claude for nonprofits," listed under "Start here" in the Claude for nonprofits collection. Pricing is one of three things the guide walks through. It also explains how to connect Claude to fundraising and donor management tools, and how to get your team started. Read it first if you are the person responsible for bringing Claude into your organization.